A machining cell lead asks how Claude would know which kind of machine belongs to which work center, or what units her times are recorded in. She is also unsure whether anyone ever entered that information.

The data-consolidate skill in Anthropic's Claude for Manufacturing plugin reads it from the `### Machining data` section of the `## Plant context` block. That section supplies the machine class to work center and cell map, the time units, and anything else the skill reads about machining. The block is written by `onboarding`, the plugin's setup skill, which starts when a user says "set us up."

If the `### Machining data` section is absent, the merge does not stop. The skill tells Claude to say so once and carry on without it, so the cell lead would get a single notice and the run would continue.